An in-house lawyer at a manufacturer is due to question a former sales director under oath, and all she has so far is a name and a large pile of collected emails. She wants an ordered plan for the questioning.

The deposition-prep skill handles this job. It is part of the litigation-legal plugin in Anthropic's GitHub repository anthropics/claude-for-legal, and she invokes it with the witness's name as the argument:

```
/deposition-prep [witness name]
```

The skill builds a deposition outline for that witness. It pulls the witness's documents from the eDiscovery platform, organizes topics around the case theory, and surfaces impeachment material that can be used to confront the witness. It is meant for requests worded like "depo prep for [witness]", "build a depo outline" or "prepare for [name]'s deposition". Like every output of the plugin, the outline is a draft for attorney review.